`AnthropicBedrockMantle` and `AnthropicBedrock` are the Anthropic Python SDK's two clients for Claude on Amazon Bedrock. `AnthropicBedrockMantle` is used with the `bedrock-mantle` endpoint. `AnthropicBedrock` is used with the `InvokeModel` API on the `bedrock-runtime` endpoint. Both are imported from `anthropic` and share the same extra dependencies.

```bash
pip install "anthropic[bedrock]"
```

```python
from anthropic import AnthropicBedrockMantle
from anthropic import AnthropicBedrock
```